MCP tunnel planning begins with a reachability check. The tunnel gives Claude a path to a Model Context Protocol (MCP) server inside a private network, so a server that the internet already reaches doesn't need one. Confirm which kind of server you have before any setup. If it is reachable from the internet, leave the tunnel out and connect Claude to it directly. This holds for Claude Enterprise, where tunnels are available, and for Claude Platform, where they are in research preview.